**Allowed workspace folders and Microsoft 365 write permissions**

**Allowed workspace folders** is the Claude for Government setting that limits which folders members can pick. It matters alongside the **Microsoft 365** card because the write permissions on that card govern only the Microsoft 365 connector. In Cowork and Code, Claude can save files to a folder on the member's own computer, and when OneDrive syncs that folder, the saved files end up in OneDrive. An administrator who wants to restrict that route narrows the available folders with this setting.